Artifacts, a feature of Claude, is where Anthropic's changelog lists the way drafts are displayed beside a chat. When Claude writes a draft in chat or in Cowork, that draft opens in a side panel next to the conversation. Reports, plans and briefs are examples of the drafts handled this way. The changelog entry is titled "Highlight part of a draft and Claude edits it right there."